**Q: Claude Campus Ambassadors dates? How long does it run, and can I still apply for Fall 2026?**

You can't, because Anthropic's Claude Campus Ambassadors program is closed for Fall 2026. The application window opened on September 1 and closed on September 12, and Anthropic said it would review applications on a rolling basis. For the students who are selected, the commitment covers a full school year: the program runs from September 2026 to June 2027. During that time ambassadors lead student-driven AI initiatives on their campuses with support from Anthropic.